An engineer who reads a risk detection alert about a paused agent usually wants to open the console next. On a self-hosted Claude Managed Agents server, the email offers a link for that only if the server knows the address where people open its console, and nothing fills in that address by default. Supply an `https` address and leave off any path. Plain `http` is usable only with a loopback address or `localhost`. The setting that takes this address is `console.url`, whose environment variable is `CMA_CONSOLE__URL`.